Users in a third-party deployment could see a model's standard entry vanish from the model picker after updating to Claude Desktop v2.31226.0 (2026-10-08), leaving a single entry whose new sessions ran with the 1M context window. This applied even to people who had chosen the standard entry earlier, though sessions begun before kept the window they had. It happened to every model that offered 1M and carried the 1M preference, which in prior releases merely shifted the starting selection for the first model. The changed keys were `inferenceModels[].prefer1m` and `modelPrefer1mContext`.